A trivia-night app shares one request builder across several Claude models. Its author needs a reliable "reason when useful" path for tiebreaker puzzles and wonders whether a matching off switch exists for rapid-fire rounds.

In the Messages API, adaptive thinking, where Claude decides for each request whether to think and for how long, is on by default. Where thinking is off by default, set `thinking` to `{"type": "adaptive"}`. That request works both on models that think by default and on models that think only when asked. In the Python SDK:

```python
import anthropic

client = anthropic.Anthropic()

response = client.messages.create(
    model="claude-opus-5-6",
    max_tokens=16000,
    thinking={"type": "adaptive"},
    messages=[{"role": "user", "content": "Solve this tiebreaker."}],
)
```

The off switch is conditional. `thinking: {"type": "disabled"}` turns thinking off only on models that accept that value, so the builder shouldn't send it to every model.